Answering as the person who asked, using that person's connectors, was the model of the earlier Claude in Slack (Legacy), where every user linked a claude.ai account and did the setup alone. Under the current model, setup is done a single time by an Owner, the team shares one agent identity backed by org-level service credentials, and its reach in each channel is decided by an admin. This is the New version, Claude Tag.